**I added one entry to `tools` for Claude's browser use tool and count 27 members. Where are the console and network readers?**

They're switched off until you enable them. This entry declares 31 member tools, the individual actions such as `navigate` and `left_click`:

```json
{ "type": "browser_toolset_20260801" }
```

Four of the 31 start disabled, which leaves the 27 you counted. The optional ones are `read_console`, `read_network`, `javascript_exec`, and `file_upload`, and Claude gets each only after you turn it on. If console output and network activity are what you're after, enable those two and stop there. For security, `javascript_exec` and `file_upload` should stay disabled unless your task needs them.